**Federated auth to the Claude API is failing somewhere inside the SDK. Which endpoint does it hit, so I can try the call by hand?**

The Workload Identity Federation exchange goes to `POST /v1/oauth/token`. The request presents the JWT issued by your identity provider using the `jwt-bearer` grant defined in RFC 7523, and the response follows RFC 6749 §5.1.

Normally the Anthropic SDK makes this call for you and repeats it before the token expires. Sending the underlying HTTP request yourself is useful for debugging, as in your case, and for languages without SDK support. Every exchange also carries the federation rule ID, service account ID, and organization ID, plus the workspace ID when the rule covers more than one workspace.